The setup component of a Claude Enterprise MCP tunnel plays a different part under each certificate option of a Helm install. Under "Setup token", it's the first thing that the install runs. Under "Your own CA", it receives a certificate authority (CA) that you created. Under "Your own server certificate", it doesn't run at all, and neither does a renewal job, which leaves you to renew the proxy's server certificate before it expires.